If three thinking events in a Claude API stream report 150, `null`, and 200, then Claude has produced about 350 reasoning tokens so far. Every number covers only the stretch since the estimate before it, which is why the numbers are summed, and `null` marks an event that brought no estimate. The total suits a progress display, but billing figures must be read from `usage`. These per-event numbers are the `estimated_tokens` field of `thinking_delta` events, a beta addition enabled by the `thinking-token-count-2026-05-13` header.